An incident response agent that diagnoses problems autonomously, remediates them, and produces post-mortem documentation can be built with the Claude Agent SDK and MCP (Model Context Protocol) tools that both read and write. The Claude Cookbook at platform.claude.com/cookbook has a recipe for this design. It is dated February 2026 and titled "The site reliability agent."